# Briefing: The On-Call Kit and Its Fictional Postmortem

**What the kit is.** The GitHub repository anthropics/oncall-kit holds Anthropic's On-Call Kit, which is meant to put Claude in a team's incident channel. Its README describes the loop this way: when an alert fires, Claude investigates and posts a first-pass diagnosis with a link behind every claim, a human decides what to do, and Claude then watches the fix land and writes down what was learned. The README marks the kit as a reference implementation that is not maintained and not accepting contributions.

**How it is built.** The kit uses skills, which are markdown instruction files that tell Claude how to do one job, such as triaging an alert or writing a handoff. Skills name capabilities like the metrics source or the pager instead of vendors, and a generated file, `STACK.md`, maps each capability to the tool that a channel has connected. A guided setup drafts the playbooks from a team's own incident history.

**What is sample material.** The repository also ships test fixtures, meaning sample data, under `test-fixtures/corpus/postmortems/`. The file `PM-INC-2005.md` in that folder is titled "Postmortem: INC-2005 silent coverage loss (FICTIONAL)". It tells of pipelines that stayed green for 3 days while 9% of tests silently stopped running, until a developer noticed. It lists one finished action item, tracking the executed-test count (done, 06-01), and one open item, considering an alert on a drop in that count.

**The distinction to keep.** INC-2005 did not happen. Its explicit FICTIONAL label means the 9% figure, the 3-day duration and the action items are invented sample content and should not be cited as facts about a real incident.